The maintainer of a meeting-summary service on Claude Fable 5.1 is about to wrap a diagnostic script in a shell function that injects headers by hand, so that test requests resemble live ones.

The wrapper is unnecessary. `drop_block_probe.py`, the Python probe that tests preserved thinking (the check that a `thinking` block returns with its earlier conversation unchanged), always sends the `thinking-binding-controls-2026-08-01` beta value by itself. Any other beta that production requests carry is added with `--beta <value>`:

```text
python3 shared/preserved-thinking-migration/drop_block_probe.py --self-test --model <the target model id> --yes --beta <value>
```

On the Claude API, the bare command without `--beta` is enough. The maintainer reads the `anthropic-beta` header of a production request and passes along whichever other values it lists. The self-test's three requests are billed at the model's normal rates and belong on a test key.